`max_tokens` (set as `MaxTokens` in the Claude API's Go SDK) can end a response while Claude is still writing a tool call. The beta tool runner, `BetaToolRunner`, which normally executes the tools Claude asks for, makes an exception here: a call that `max_tokens` cut off is not run. The handler function registered for that tool is therefore not invoked for the truncated call.